Early versions of Claude in Chrome, Anthropic's browser extension for Claude, were used inside Anthropic for everyday work. In August 2025 the company reported that it had seen appreciable improvements from using them to manage calendars, schedule meetings, draft email responses, handle routine expense reports and test new website features.